`GET /v1/organizations/external_storage` is the Admin API endpoint that lists all of an organization's customer-owned buckets for Enterprise Frontier Safeguards (EFS, in beta on Claude Platform). Results come newest first, 20 per page. Passing `?limit=` raises the page size to as many as 1,000. To continue past one page, take `next_page` from the response and pass it as `?page=`.